Flagging stops for a control in the Compliance API's daily Security posture check while a certain stand-in record for it remains open. The record closes when the response shows the attestation, when a newer Activity Feed activity comes in, or when the control fits some other decision-table row on two consecutive runs. This record is the placeholder for rows 9, 11, and 15, which is keyed on the control alone.